Mei-Ling has the inspector open in Claude Desktop and is scrolling through a long tree of elements, hunting for the bus-timetable view she wrote. She finds one embedded frame near her tool's output, but her own markup isn't directly in it.

Her timetable is an MCP App, an interface that Claude displays for an MCP tool call, and Claude Desktop loads it two frames deep. To locate it in Developer Tools, she inspects the tool call element and looks for an iframe nested inside another iframe. The MCP App is loaded as the content of the inner iframe, so the outer frame she found is one level too high.

Developer Tools are available after she enables Developer Mode under **Help > Troubleshooting**, and they open with `Cmd+Option+I` on Mac or `Ctrl+Shift+I` on Windows.